With a `gcp_service_account_key` credential in a Bundle, Claude Tag gets an access token from Google and adds it to Claude's request. The credential's `allowed_hosts` lists the hosts of the Google APIs that Claude calls, such as `storage.googleapis.com`. Google's token host doesn't need to be listed. The type is part of the Claude Tag API (beta, Claude Enterprise organizations only).